# How to create and start a session in Deal Desk

Deal Desk is the sample app of Anthropic's Claude Managed Agents workshop in the cwc-workshops repository. Its "New Session" modal POSTs to `app/api/sessions/route.ts`, where TODO 2 calls `client.beta.sessions.create()`. The call brings together the agent, the sandboxed environment, memory and file mounts, and optionally a vault.

1. **Point at the agent.** Use `ids.agent`, which always means the latest version. Running `bin/enable-multiagent.sh` adds the sub-agent roster as a new agent version, and sessions created afterwards pick it up automatically.

2. **Mount the files.** No toggle governs this step, since files are always mounted. Add one entry to the `resources` parameter for each ID in `ids.files`:

```ts
{ type: "file", file_id, mount_path: "targets/0.csv" }
```

3. **Attach memory if the Memory toggle is on.** The memory store also goes into `resources`, with read-only access:

```ts
{ type: "memory_store", memory_store_id: ids.memoryStore, access: "read_only" }
```

4. **Pass the vault if the MCP toggle is on.** The vault holds the MCP credentials and has its own parameter instead of a `resources` entry:

```ts
vault_ids: [ids.vault]
```

5. **Start the run.** The session moves from idle to running when its first `user.message` event arrives. That work belongs to TODO 3 in `app/api/steer/[id]/route.ts`, the route that the chat input POSTs to. The handler builds either a `user.message` or a `user.define_outcome` event from the request body and appends it with `client.beta.sessions.events.send()`.